**Claude Community Ambassadors: What the Ambassador Does and What Anthropic Provides**

Anthropic's Claude Community Ambassadors program pairs work done by local organizers with support from the company. Setting the two sides next to each other shows how the arrangement operates.

| Area | The Ambassador's part | Anthropic's part |
|---|---|---|
| Local events | Hosts meetups, workshops and hackathons for builders in the city | Covers event funding, ready-to-use content, swag, and promotion through Anthropic's channels |
| Demos and teaching | Runs live demos, prototypes ideas, and shares knowledge with the community | Gives monthly API credits to power the demos |
| Product input | Brings the community's perspective to Anthropic's product teams | Gives access to pre-release features and Builders Council sessions |

The first row happens in many places, because Claude Community Events are hosted globally by Claude Community Ambassadors. The third row is how Ambassadors can influence what gets built: they have access to features before release and carry local views back to the product teams.

One item is absent from Anthropic's column. The program doesn't include direct payment to Ambassadors. Anthropic lists its benefits as including event sponsorship, API credits, networking, swag and recognition. The Ambassador isn't charged for this support either, as event sponsorship, API credits, swag and resources all come at no cost to them.